Reaching an outside service like Slack, Linear, or Google Drive from Claude Code is the job of MCP connectors. The same holds for automated work in the cloud. When you save a cloud scheduled task, a research preview feature previously known as a routine, a set of connectors is stored in its configuration alongside the prompt and the repositories, and the task's **Edit** dialog lists connectors among its settings.